Someone working with an AI model can place the most important material first, break a long job into parts, and provide essential background again. These habits fit the way the context window works: it has a fixed size, and the model cannot attend to anything outside it. Claude Academy's AI Capabilities and Limitations course calls them front-loading, chunking and re-supplying critical context, and it groups all three as context-as-leverage strategies.